**Q: How much bigger does a crop actually get with the Claude Cookbook zoom tool? Any real numbers?**

The notebook's manual test gives one example. Its chart is 1325x777 pixels, and Claude sees it at that same size because the `prepare_image()` resize helper leaves it unchanged. The test calls `handle_zoom()`, the Python helper that crops from the original and magnifies the result, on the top 30% of the chart:

```python
view = prepare_image(chart_image)
result = handle_zoom(chart_image, view.size, x1=0, y1=0, x2=view.width, y2=int(view.height * 0.3))
```

That cropped a 1325x233 px region and returned it magnified to 2576x453 px. The text block in the result read:

```
Zoomed into (0,0)-(1325,233) of the image you see at 1325x777px: a 1325x233px region of the original, returned magnified to 2576x453px.
```